The owner of a small bicycle repair shop is writing a script that turns mechanics' scribbled notes into tidy customer summaries. He wants to try it with the Claude API while spending as little as possible up front, and he has no Claude subscription.

Buying credits is the route that fits him. Credits are purchased in the Claude Console, on the Billing page at `platform.claude.com/spending/billing`. The smallest purchase allowed is $5 USD, so that amount is his entry cost. He can't skip the step by waiting for a signup bonus, because new Claude API accounts come without free credits, and the API offers neither a free tier nor a self-serve trial. All payments are in USD, and standard accounts can pay with major credit cards. Once the script is running, he can follow its usage in the Claude Console.